Usage limits drain faster with Fable 5.2, Fable 5.1, and Fable 5 than with other Claude models. For Pro plans and standard Team seats, which have Fable models included from November 9 through November 16, 2026 at 11:59 pm PT for the Claude Fable 5.2 launch, this means checking Settings > Usage regularly and applying the Fable limit reset to restore Fable usage if it runs out early. Chats won't switch to Fable on their own that week, because the default model stays the same; a Fable model has to be chosen in the model picker.